Three launches sit on the calendar of a museum audio-tour scripting vendor. One uses a fresh bucket that the vendor holds, one uses a vendor bucket already receiving data from another workspace, and one gallery keeps its own bucket. The developer wants to know how to confirm each one.

Enterprise Frontier Safeguards (EFS) on Claude Platform has a separate check for each case:

- **Platform-held bucket:** Send harmless test requests with the customer's user profile ID through the workspace with EFS on. Watch for new objects under `slab/` or `safeguards-data/slab/`, then wait 10 minutes after the first before sending real traffic.
- **Platform-held bucket that another workspace already sends data to:** Follow "Check your setup" in Anthropic's EFS setup guide.
- **Customer-held bucket:** Use the check for a linked workspace, the workspace that carries that customer's requests.